**Briefing: how the rulebook fared in the run1-toml difference report**

Anthropic's code-migration-kit-with-claude-code repository keeps artifacts from the kit's first dogfood run in `examples/run1-toml`. One of them, `diff-report.md`, compared two TypeScript translations of `encoder.py` from toml 0.10.2. Translation A was written to the migration rulebook, and Translation B was a scratch baseline written independently of it.

**The score.** The report found 14 material differences. It ruled the rulebook right on 9, B's independent ("native") answer right on 2, both defensible on 2, and both wrong on 1.

**How solid the wins were.** According to the report the rulebook's wins were real, and it named rows 5, 7 and 10 as decisive and backed by evidence. It qualified this in two ways. Four of the nine wins came from the posture of rulebook section S0, "translating, not improving", and not from a specific written rule. The two native-right rows and the both-wrong row all concerned questions the rulebook had never answered.

**The diagnosis.** The weakness, the report concluded, was silence and not wrong rules. A carried nine SILENCE markers, placed where the rulebook or inventory gave no answer, and they encoded 8 distinct questions. Two of those gaps, float formatting and index semantics, let observable parity defects into A.

**What it proposed.** The report closed with 10 amendments to the rulebook and inventory. Amendment 9 alone addressed three of A's nine markers: it asked for a no-analog-types scope row giving Decimal, numpy scalars and pathlib each an explicit disposition, either dropping the type with a shim class preserved or providing a typed extension point. Amendment 1 proposed a `BUG(port)` marker for defects inherited from the original, because B's author had to guess the policy on such bugs and A reproduced them without any machine-findable record that they were bugs.